**Flagging a failed tool call**

A tool lookup that fails still goes back to the Claude API as a `tool_result` block, with a marker that separates it from a normal result. In this Python expression, `b` is the model's `tool_use` block and `r` is the text that the tool returned.

```python
{"type": "tool_result", "tool_use_id": b.id, "content": r} | (
    {"is_error": True} if r.startswith("ERROR: ") else {}
)
```

Text beginning with `"ERROR: "` triggers the marker, `"is_error": True`. That prefix check is how the `run_task()` loop in the Claude Cookbook's latency optimization guide detects failures.